Ben likes small services. For his CI-to-Claude bridge he plans two programs: one that accepts HTTP requests and another that talks to Claude Code. He is stuck on how the first would hand events to the second.

In a webhook channel for Claude Code, an MCP server that pushes events into a session, the two parts share one process. The HTTP listener forwards each POST by calling `mcp.notification()`, so it needs access to `mcp`, the MCP server instance connected to Claude Code over stdio.

A single process doesn't force a single file. The TypeScript example fits everything into `webhook.ts`, but in a larger project Ben can split the code into separate modules, for example one for the listener and one for the server setup. Channels are in research preview, and Team and Enterprise organizations must explicitly enable them.